**Planner model and executor model share one Claude thread, with different system prompts. Both prompts are frozen. Still failing. What did I miss?**

Freezing each model's last `system` and `tools` was correct, but this layout has a remaining failure. The prefix check verifies that the conversation before a `thinking` block is unchanged. Where one model runs that check on blocks the other model produced, it is sending a different `system` or `tools` than those blocks were produced after. The model switch alone isn't the cause.

With `adaptive` thinking, set `prefix_mismatch_behavior` to `"drop_block"` on the requests of the model doing the checking. Without `adaptive` thinking that value isn't available, so move both models to one shared `system` and `tools` and delete all earlier thinking once.